An access token with the `org:admin` scope lets a caller manage a whole Claude Console organization, and there are two ways to obtain one. A person working at a terminal signs in with the `ant` command-line tool (CLI) and requests that scope. An automated job takes a different route when its platform has an identity provider: it uses Workload Identity Federation (WIF). In that case an admin creates a federation rule, and the rule grants the `org:admin` scope.